**Stepping up one level or all the way out**

Lin, a product designer, has changed a label nested in a group inside a mockup. Sometimes she wants to climb a single level to reach neighboring layers, and other times she's finished with that mockup altogether.

Claude Design and Claude Slides give her two keys for coming out of nested content, where layers sit inside an artboard, objects sit inside a slide, and a group contains its own objects. Escape finishes editing text, and then takes her out of the artboard, or back out to the slide in a deck. Shift+Return (Shift+Enter on Windows) goes up one level at a time.

For the smaller move, she presses Escape to finish the text and then Shift+Return. To leave the artboard, she presses Escape again after the text edit ends. Return takes her back in.